A consultancy is moving its analysts' Claude Desktop data with an automatic import. The operations manager expects a day of support tickets as people rewrite project descriptions and pick their working folders again in Cowork.

Claude Desktop v5.1231.0 (2026-11-10) removed that work. It changed the managed key `claudeAiImport` so that, with `automatic3pImport`, the copy kept Cowork projects' descriptions and folders, along with Cowork sessions' folders.

The folders are connected again without asking the person. Cowork can therefore read and change the files in them just as it could before the move, with no prompt to approve the connection. The manager makes sure devices run v5.1231.0 or later before the automatic copy happens, and tells analysts that Cowork will have its earlier access to their folders as soon as the copy is done.